**A reminder script fails on an empty email**

A script that emails reminders to course participants stops halfway because one record has no address. Its author, Farah, runs internal tools at a publishing house and reads the Claude API's List Academy Enrollments endpoint, `GET /v1/organizations/academy/enrollments`.

In each enrollment, `actor` identifies the member taking the Claude Academy course. A `user_actor` has `user_id`, a tagged ID with the `user_` prefix, and `email_address`, which is null if the member has no verified address. Code should check `type` before reading the other fields, because other actor types can be added. In Python, on a parsed enrollment:

```python
actor = enrollment["actor"]
if actor["type"] == "user_actor" and actor["email_address"] is not None:
    print(actor["user_id"], actor["email_address"])
```

The endpoint needs an Admin API key with the `read:academy` scope and a Claude Enterprise organization. Claude Platform (Claude Console) organizations and those with HIPAA readiness enabled are excluded.